**`$.clock.every` with `$.process.run`: polling pull request checks**

`$.clock.every`, started in a `session.start` hook, lets a Claude Code mod run `gh pr checks` each minute and display the outcome with `$.ui.status`.

```javascript
on('session.start', async ($, e, next) => {
  $.clock.every(60_000, async () => {
    const status = await $.process.run(['gh', 'pr', 'checks', '--json', 'state'])
    $.ui.status('checks: ' + summarize(status.stdout))
  })
  return next(e)
})
```

`summarize` is a function you write to condense the JSON output into a few words. Since the hook doesn't wait on the timer, session startup isn't delayed. The status line first shows up after one minute.